**Troubleshooting Workforce Identity sign-in for Vertex in Claude Desktop on 3P**

The checks below concern `inferenceVertexWorkforceOidc`, the object (since 1.10628.0) in which Claude Desktop on 3P describes the organization's OpenID Connect identity provider (IdP) for Vertex sign-in.

**The app rejects the sign-in callback because of its referrer.** The host of the authorization URL is accepted as the callback's referrer. Open the app log, which names the host that was rejected, and add that hostname to `additionalRedirectReferrerHosts`. Separate several hostnames with spaces.

**The IdP rejects `offline_access`.** That scope is part of the default for `scopes`, a space-separated string that falls back to `openid profile email offline_access`. If the provider refuses it on this client, turn on the boolean `omitOfflineAccess`. The cost is that users sign in again every time the token expires, so enable it in this situation only.

**Users are asked to sign in at each token expiry.** Check whether `omitOfflineAccess` is on when the IdP does not actually need it.

**The redirect URI registered at the IdP says `localhost`.** The enum `redirectHost` accepts `127.0.0.1` or `localhost`. Choose `localhost` only when the registered redirect URI specifies it.

**The issuer value is in doubt.** `issuer` must be an HTTPS issuer with OIDC discovery, written as the discovery URL minus `/.well-known/openid-configuration`. Compare it with the `issuer` field inside the discovery document: when that field ends in a slash, the configured value needs one too. Instead of an issuer, you can supply the HTTPS endpoints directly. `authorizationUrl` and `tokenUrl` work as a pair and are used when no issuer is set.